The creator of a Managed Agents agent on Amazon Bedrock can be described four ways. An IAM user appears as `iam_user_actor` with `arn` and `iam_user_id`, an IAM role as `role_actor` with `arn` and `role_id`, and a root user as `root_user_actor` with `arn`. A person appears as `person_actor`, with their identity provider in `issuer` and their subject there in `subject`. These sit under `created_by` in the Anthropic Terraform provider's `anthropic_beta_bedrock_agent` data source. Every version reports the same creator, and the attribute is null if none was recorded.

```hcl
data "anthropic_beta_bedrock_agent" "lookup" {
  agent_id = "<agent ID>"
}

output "creating_role" {
  value = data.anthropic_beta_bedrock_agent.lookup.created_by.role_actor
}
```